Harvest season brings a temporary crew to an orchard cooperative, and the developer keeps a calendar reminder to adjust by hand who gets the company's crop-log add-on. She would prefer a scheduled job that sets the crew's access in August and undoes it in November.

In the Plugins API for Claude Enterprise organizations, installation settings control who can use an organization-owned plugin. A setting can be made for the whole organization or for one group, so the crew's group can have its own.

```http
GET    /v1/organizations/plugins/{plugin_id}/installation_settings
POST   /v1/organizations/plugins/{plugin_id}/installation_settings/{target}
DELETE /v1/organizations/plugins/{plugin_id}/installation_settings/{target}
```

The job reads current access with the `GET`, sets the group's setting with the `POST` in August, and removes it with the `DELETE` in November. That `DELETE` removes either kind of setting, organization-wide or group. The Enterprise Admin API key uses `read:plugins` for the read and `write:plugins` for the changes.